MTok is the unit in which Anthropic quotes Claude API model prices. It stands for one million tokens, so a rate written as $5 / MTok means $5 for every million tokens. All prices are in USD. Each Claude model carries five separate per-MTok rates: base input tokens, 5-minute cache writes, 1-hour cache writes, cache hits and refreshes, and output tokens. The three cache rates apply to the prompt cache, where a prompt prefix can be written and later read back.